Amara, an IT administrator, inherited a developer laptop with a tangle of shell startup scripts. She suspects that one of them makes Claude Code use looser sign-in checks for its connected tools, and she wants proof from a running session.

The looser behavior is compatibility mode. Claude Code v2.1.323 or later enters it when `MCP_SDK_GENERATION=v1` is set, and then connects to Model Context Protocol (MCP) servers with the earlier handshake and weaker sign-in checks. A debug log shows whether a session with an MCP server runs this way. Amara starts the session with:

```
claude --debug-file /tmp/claude-debug.log
```

She then searches `/tmp/claude-debug.log` for `mcp runtime arm`. In compatibility mode, that line ends with `(source: env_v1_compat)`. If she finds that ending, she should remove the variable when the servers work without it, since credentials can otherwise cross the network unencrypted.